Late one evening, a project manager wants three chores done without opening three apps: check the next day's schedule, answer a colleague, and look up where an appointment is. Fastmail says its MCP server, listed in the Claude marketplace, handles requests like these in plain language. MCP is an open standard through which AI clients reach external data and tools. After Claude is pointed at the Fastmail server, Fastmail's examples of what a user can ask are "what's on my calendar tomorrow?", "draft a reply to Sarah's email about the Q3 budget", and "find my dentist's address in my contacts". According to Fastmail, Claude does these things against the user's real Fastmail account, so the answers come from the manager's actual calendar, mail and contacts.